Amara is preparing her first contribution to Anthropic's collection of Claude example code. Her new guide points to another file in the same repository, to an outside blog, and to a page whose address begins with `http://`. She wants to know how each should be written before a reviewer sees it.

The link-review command in anthropics/claude-cookbooks, at `.claude/commands/link-review.md`, lists three best practices that Claude checks:

- Links should use HTTPS where possible.
- Internal links should use relative paths.
- External links should be to stable, reputable sources.

Each one applies to a link in her guide. The `http://` address should become HTTPS if that is possible. The pointer to the neighboring file is internal, so it should be a relative path. The blog link is external, so Amara should ask whether it is a stable, reputable source.